Two `disabled` values followed by one `enabled` value configure the AWS account of an Enterprise Frontier Safeguards (EFS) platform on Amazon Bedrock. The `disabled` ones go to `anthropic-efs` (EFS) and `anthropic-edc` (Enterprise Data Controls), which blocks inheritance should the AWS Organization enroll, though zero data retention on the account could end too. The `enabled` one goes last, to `anthropic-efs-platform`. All three changes use one command with different `--program-identifier` and `--opt-in` values, shown here for Enterprise Data Controls:

```bash
aws bedrock put-trusted-access-program-account-enrollment \
  --program-identifier anthropic-edc \
  --opt-in disabled \
  --region us-east-1
```